**How can I tell that a history entry was scrubbed on purpose, and by whom? I assumed the redactor replaces the original author.**

The original author is kept. Claude Managed Agents memory stores (public beta) record a memory version, an immutable snapshot, for every change to a memory, and each version carries a `created_by` actor object. Redacting a version leaves `created_by` in place and adds two fields: `redacted_at` and `redacted_by`. Those two appear only after redaction, so they mark the version as redacted. One record therefore answers both questions. `created_by` identifies who made the change to the memory, while `redacted_by` and `redacted_at` show who later scrubbed the version's content and at what time.